One day looks bad and the next looks good when a whole shift of output is booked to the wrong date. This happens if a shift running past midnight is assigned by the wrong rule. Some plants count it toward the day it started and others toward the day it ended, with no universal convention to settle the matter. The Claude for Manufacturing plugin records this warning in its onboarding reference file, `time-config.md`.